With a launch close, a product lead at an insurance-software startup is asked to approve two weeks for automated scoring of her team's long-running agent. She sees it as a final quality check that would slow development down.

The Outtake team reached a different conclusion while building the Recon Agent, its autonomous cyber investigator built on Claude. As Anthropic's July 22, 2026 article reports, the conventional view treats evals (graded, repeatable checks of an agent's run) as a quality gate for reliability. For long-running agents, Outtake found, the bigger payoff is speed.

The team's advice is to use manual "reflections," the reviews that people do by hand after an agent runs, as a roadmap to automated evals that tighten dev cycles. The product lead's team could start from the reviews it already does and turn them into automated checks.